**What a rejected client tells you**

Gustavo inherited the admin role at a solar installer. After a weekend cleanup of old credentials in Google Cloud, staff can no longer sign in to the company's Google Drive connection in Claude Desktop, which runs on third-party inference. One user's `main.log` contains `invalid_client`.

For a Google MCP server, that message has two possible causes, and both concern the OAuth client, the credential pair created in Google Cloud that the server's entry uses. Either the **Client secret** in the entry doesn't belong to the client named in **Client ID**, or the secret was deleted in Google Cloud. Given the cleanup, Gustavo suspects a deletion, though a secret pasted from a different client produces the same message.

The remedy is identical in both cases: add a new secret to that client, update the entry, and have users sign in again.